Context editing and compaction are beta context-management features of the Claude API, passed as `edits` in `context_management`. They work best in conversations that outgrow the context window. In the Claude Cookbook's cost eval (August 9, 2026), a Sonnet agent's longest task was six turns of small JSON results, so the tool-clearing and compaction triggers were never reached and there was too little prior thinking for thinking clearing to matter. Cost stayed near $0.050 per task. The context-editing edits used, under the beta `context-management-2025-06-27`, were:

```python
CE_EDITS = [{"type": "clear_thinking_20251015"}, {"type": "clear_tool_uses_20250919"}]
```